**Finding and assigning tasks through Claude**

For listing tasks, the tool names offer a general `listTasks` along with `listTasksByWorkflowRun` and `listWorkflowTasksByWorkflow`. Fetching a task corresponds to `getTask`, assignment to `assignTask`, and listing assignees to `listTaskAssignees`. These six task tools belong to the Process Street integration for Claude, whose marketplace listing says that users can check task status among other activities.